**I added `fallbacks` halfway through a message thread and got a 400 with `thread_fingerprint_mismatch`. Are fallbacks just unsupported on threads?**

They're supported. Server-side fallback, where another model can answer in place of the one you requested, is available with message threads (beta) on the Claude API. The catch is consistency: `fallbacks` has to appear on every request of the thread or on none of them, so you make the choice at the create request. A continue request that introduces the field, or one that drops it, gets the 400 error with the code `thread_fingerprint_mismatch`.

Only the field's presence is fixed. You can change the value of `fallbacks` from one request to the next. To use fallbacks on this conversation, start a new thread whose create request includes the field.